For a tutoring chat on `claude-opus-5-6` that runs long and has detailed standing instructions, a developer may want old turns summarized automatically while the instructions stay cached through each summary. The Anthropic Python SDK does both in one call to `client.beta.messages.create`, using threshold compaction (beta `compact-2026-01-12`) and a prompt caching breakpoint on the system text block.

```python
client = anthropic.Anthropic()
messages = [{"role": "user", "content": "Teach me linear algebra"}]
response = client.beta.messages.create(
    betas=["compact-2026-01-12"],
    model="claude-opus-5-6",
    max_tokens=16000,
    system=[{
        "type": "text",
        "text": "You are a patient math tutor...",
        "cache_control": {"type": "ephemeral"},
    }],
    messages=messages,
    context_management={"edits": [{"type": "compact_20260112"}]},
)
```